Claude Code Action runs on the user's own infrastructure: it executes entirely on the user's own GitHub runner. The Anthropic API calls it makes go to whichever provider the user has chosen. The options that anthropics/claude-code-action supports for authentication are the Anthropic direct API, Amazon Bedrock, Google Vertex AI and Microsoft Foundry.